T-Mobile and Harvey are the two companies featured at the top of Anthropic's customer stories page, claude.com/customers. Each appears in a paired line. The first reads "Over 140 million customers count on T-Mobile," followed by "T-Mobile counts on Claude." The second reads "The world's top lawyers count on Harvey," followed by "Harvey counts on Claude." The customer figure and the description of Harvey's users are claims made by the page.